When a Claude Enterprise organization has changed the files of a Plugin that it owns and wants to store them as a new version, it uploads them over HTTP. The request identifies the Plugin by its ID, a string beginning with `plugin_` such as `plugin_01JyHfbRkZvD1gW7oTqXc3Ne`, placed in the URL path:

```
POST /v1/organizations/plugins/plugin_01JyHfbRkZvD1gW7oTqXc3Ne/versions
```

This operation is Create Plugin Version, part of the Claude Plugins API, and its general form is `POST /v1/organizations/plugins/{plugin_id}/versions`. It is closed to Claude Console organizations and to those with HIPAA readiness enabled.